Version 2.2.0 of the Anthropic CLI (`ant`), dated 2026-10-23, added support for message threads. It also added usage and cost reports by dimension and marked the older reports as legacy. The usage and cost reports were extended in version 2.8.0 (2026-11-09), which added filtering and grouping by parent organization.